To report how far a variant moved a metric in a hillclimb eval report from the claude-api skill, `state.json` needs an average difference and a range of uncertainty around it. The average is taken over each case's variant mean minus its reference mean and is stored as `mean`. The range is a Wald confidence interval over the same per-case deltas, stored as `ci_lo` and `ci_hi`. Together with a number `n` and a boolean `significant`, these fields make up the schema v2 type `PairedDelta`:

```ts
{ mean: number, ci_lo: number, ci_hi: number, n: number, significant: boolean }
```